**Q: My Claude Code panel in VS Code won't get past the sign-in screen. We go through a company gateway. Any ideas before I reinstall everything?**

Start with the extension's version. When your organization manages Claude Code from the Enterprise Admin Console and uses a gateway, the fix for a VS Code panel that stays on its sign-in screen is to update the Claude Code VS Code extension to version 2.1.336 or later. The extension needs this update in addition to the `claude` command, which has the same 2.1.336 minimum for the organization sign-in, so check the extension even if your terminal version is current.